**Scheduling volunteers with a calendar, a roster and a map**

Food bank coordinators want an assistant that fills delivery shifts. Some requests need only a roster lookup, while others need the roster, the calendar and a distance check. The developer planned two separate pipelines, one for reasoning and one for lookups, on the belief that they could not share a conversation.

The split is unnecessary. Adaptive thinking on the Claude API can be combined with tool use, with either one tool call or several. The combination carries an obligation for the application: it needs to pass thinking blocks, the blocks that hold Claude's reasoning, back correctly. The code that sends the conversation back to Claude therefore has to handle those blocks as well as the tool calls.

Anthropic's cookbook entry "Use thinking with tools" shows adaptive thinking with one or several tool calls and how to pass the thinking blocks back.